**Q: How do I stop the Anthropic Python SDK from sending one of its own headers, say `x-stainless-timeout`? Do I have to match the capitalisation exactly?**

Pass `omit`, a value exported by the `anthropic` package that removes a header, in place of the header's value. In version 1 of the SDK, the casing doesn't need to match:

```python
from anthropic import Anthropic, omit

client = Anthropic()
client.messages.create(..., extra_headers={"X-Stainless-Timeout": omit})
```

This request goes out with no `x-stainless-timeout` header. Earlier versions still sent the header for the same call. The difference comes from v1 matching header names case-insensitively wherever it merges headers, and `omit` follows the same rule.